**When the connector restriction blocks someone, what do they see? And I get an alert as the admin, don't I?**

You don't get an alert. On Claude Enterprise, "Restrict verified-domain connectors to your enterprise" doesn't notify admins, and only the person attempting the connection sees the failure.

A block occurs when someone on a Claude account outside your Enterprise tries to connect a supported service with an email address on your verified domains. The connection fails at sign-in with this message:

"This corporate identity belongs to an Enterprise that manages access through their own Claude account. Sign in to your organization's Claude account to use this connection."